Volunteers at a seed library dictate notes about donated packets, and the app asks Claude for a record with species, year and quantity. The developer added custom annotations to the schema for the form builder, and the save function assumes that every reply matches the schema.

Two migration steps for Claude Sonnet 5.6 apply here. Both concern Messages API code that uses structured outputs or strict tools, the features in which the developer supplies a schema for the model's output or tool input. First, the code handles output that fails the schema, so the save function gets a path for a record that doesn't match. Second, nonstandard keywords come out of the schemas sent to the API, so the form-builder annotations move elsewhere in the app.

The steps are the same from every starting model: Claude Sonnet 5.5, 5, 4.6, 4.5 and 4, and Claude Haiku 5.5 and 4.5.